**`claude plugin prune`**

`claude plugin prune` is a Claude Code command that removes orphaned auto-installed plugin dependencies. It was added in version 2.1.121 (April 28, 2026). A related flag came with it: passing `--prune` to `plugin uninstall` cascades the removal, so that it happens as part of uninstalling a plugin.

```
claude plugin prune
```